To learn when members of a Claude Enterprise organization started receiving a different version of a plugin, look at the organization's Compliance API Activity Feed. Whether the plugin was promoted to another version or rolled back, the switch of the served version is logged as `claude_plugin_served_version_updated`. It is a separate event from `claude_plugin_updated`, which marks the upload of a new version to an existing plugin.